A customer service representative, three years into the job, fears that AI will shrink her role. She would like to hear from someone in her position at a company that already uses it.

Vatsal Kaushik works on the customer support team at Gumroad, an e-commerce platform for digital creators. In Anthropic's case study he said, "Claude has effectively promoted us customer supporters at Gumroad."

He described a before and an after. Just months earlier, the team primarily answered creators' questions after they reached out. "Now, not only do we resolve queries faster but also actively improve the platform by shipping features and squashing bugs," he said. In Kaushik's account of his own team, the role grew to include development work alongside answering questions.